A data engineer, Arjun, keeps a database password file in his home directory and wants it out of reach of the commands Claude Code runs in its sandbox. He would also like to commit the rule so that teammates get it.

The Claude Code setting `sandbox.credentials.files` protects credential files or directories from sandboxed commands. It is unset by default. Its value is an array of objects, each with a `path` and a `mode` of `"deny"` or `"mask"`, along with optional mask fields.

```json
{
  "sandbox": {
    "credentials": {
      "files": [{ "path": "~/.pgpass", "mode": "deny" }]
    }
  }
}
```

The key works in any settings file, so this `deny` rule can live in the project's `.claude/settings.json`. A `mask` entry cannot be shared that way, because Claude Code drops `mask` entries from `.claude/settings.json` and `.claude/settings.local.json`.